**`destructiveHint: true` in `auto` and `plan` permission modes**

`destructiveHint: true`, set explicitly in a tool's annotations, keeps the auto mode classifier from approving calls in place of your `canUseTool` callback. This matters in the Claude Agent SDK's `auto` and `plan` permission modes for tools whose `permission_policy` is `always_ask` (TypeScript only, v0.3.301 or later). Without it, the classifier can approve some of those calls, since an unset hint counts as `false` for them rather than defaulting to `true`.

```typescript
tool(
  "get_temperature",
  "Get the current temperature at a location",
  { latitude: z.number(), longitude: z.number() },
  async (args) => ({ content: [{ type: "text", text: `...` }] }),
  { annotations: { destructiveHint: true } }
);
```